At a national veterans' charity, every Claude question still lands on one person, Ingrid, who led the rollout. She cannot coach everyone alone, and some parts of the organization have not been approached at all.

Expansion, the fourth and final phase in the Claude for nonprofits admin guide, covers advanced use cases and impact, and it recommends two actions that fit. The first is running internal train the trainer programs to build expertise. The Claude train the trainer program, a self-paced course, is the listed resource for this. The second is identifying new organizational functions that are interested in adopting Claude.

Ingrid has several experienced colleagues take the course at their own speed and then teach others. She also asks teams such as finance and volunteer services whether they want to start. The case studies hub is another resource for this phase.